Amara, an event planner, has several connectors turned on in Claude for her work. In one conversation she asks about her Function lab results, then switches topics and asks Claude to use another of her connected tools. Claude asks for her consent before going ahead, and she wonders whether something broke.

This is intended behavior of the Function Health connector, which brings a Function member's lab results into Claude for Pro, Max, and Ultra users in the United States. In conversations where Function data is being discussed, the user is required to consent to each integration. The requirement protects sensitive health data from being shared inadvertently with other integrated connectors.

Amara can give consent if she wants that tool used in this conversation. Should she call on a further integration in the same chat, it needs her consent as well.